Code that renders a Claude API stream of thinking summaries needs to know when a new block opens and what content has just been added. In the Anthropic Python SDK, separate events answer those questions. The kind of the new block is read from `event.content_block.type`, and the newly added piece is read from `event.delta`:

```python
for event in stream:
    if event.type == "content_block_start":
        kind = event.content_block.type
    elif event.type == "content_block_delta":
        delta = event.delta
```

Here `stream` comes from `client.messages.stream`. The opening event is named `content_block_start`, and the incremental one is `content_block_delta`.